**The file loads everywhere, but MCP Registry HTTP login is rejected**

Browsers and other clients may read `/.well-known/mcp-registry-auth` correctly while the official MCP Registry, which is in preview, is unable to use it. In that case the publisher should look for the Registry's own fetch failure inside the login error. It may be a timeout (`dial tcp <ip>:443: i/o timeout`), a 403 response (`HTTP 403: failed to fetch key from ...`) or a 301 redirect (`HTTP 301: failed to fetch key from ...`). The overall failure that `mcp-publisher login http` shows in this situation is `token exchange failed with status 401`.